**Q: My Claude iPhone widget shows content from one of my apps, yet I never tapped Allow. I thought every widget had to ask first?**

Not all of them do. Among custom widgets in Claude for iOS (beta on Pro, Max, and Ultra), one that receives an app's content from a scheduled task or a chat doesn't ask. A scheduled task can use most of the apps you've connected to Claude, and that includes apps you connect later.

To stop new content from arriving, delete the task. Deleting the widget clears its content from the widget itself, but copies may remain in other places, such as the chat where you made it.